Real-time flagging of policy violations in each prompt and response comes from Prompt Security, while correlation of Claude activity with the rest of a team's security telemetry comes from Singularity AI SIEM, which speeds investigation, detection, and response. Both belong to SentinelOne's Claude Compliance API integration, meant to give security teams visibility and control as they adopt Claude across the enterprise. Conversation content reaches the Compliance API from Claude Enterprise only, not from Claude Platform.